A missing passkey may still be reachable, so look on your other devices first or scan the code shown by "Use your phone." If the passkey that locked your website logins in Claude is truly gone, the remaining step permanently deletes those logins while leaving the accounts on the sites as they are; existing signed-in sessions may continue. That step is called "Start over," and it appears on the sign-in card and in your saved logins. The saved logins beta is reaching US Pro, Max, and Ultra plans gradually.